**Glossary: terms for ending a session when signing in with Claude**

These definitions apply to signing in with Claude, a Beta Service whose endpoints and parameters can change.

**Sign-in connection.** The link between a person and an app that forms when the sign-in includes the `offline_access` scope. A sign-in that lacks `offline_access` forms no connection.

**Revocation request.** The request that ends a token or a connection. For sign-in, the target goes in the `token` parameter. Other identifiers aren't available: a sign-in has no user profile, and no `connection_id` appears in its token response.

**Public client.** A client that sends no client assertion. Its revocation request consists of two parameters, `client_id` and `token`. If it sends `connection_id` or `user_profile_id`, the revocation endpoint answers with `unauthorized_client`, and the fix is to send `token`.

**Newest refresh token.** The refresh token most recently issued for a connection. Revoking it, or the access token that arrived alongside it, ends the connection together with every access and refresh token that belongs to it. A token that predates the person's latest sign-in with `offline_access` leaves the connection in place.

**`revoked_connection_ids`.** A field in the revocation response. It is empty when the app revokes the access token of a sign-in without `offline_access`, because only that single token ends and no connection existed.

**`invalid_grant` on a refresh.** The error that reports a refresh token as expired or no longer valid. The app has to sign the person in again.